**Is `deny_message` just a log note, or does the agent read it? And may I set it on approvals too?**

The agent does see it. In Claude Managed Agents, `deny_message` is an optional field of the `user.tool_confirmation` event, and its text is surfaced back to the agent so that the model learns why you rejected the call. It belongs only with `result: 'deny'`, so leave it off when you allow a call. A denial without it is fine as well. Here is a TypeScript rejection of a tool-use event that arrived with `evaluated_permission === 'ask'`:

```ts
await client.beta.sessions.events.send(session.id, {
  events: [{
    type: 'user.tool_confirmation',
    tool_use_id: event.id,
    result: 'deny',
    deny_message: 'Run the test suite before deploying.',
  }],
})
```